**A reconnect that fails without saying so**

At a veterinary clinic, a Go scheduling assistant reattaches to its Claude Managed Agents session after network drops. Occasionally it exits quietly or shows stale messages again, and the logs hold nothing. Both of its `for ... Next()` loops simply end, with no error check afterwards.

Reconnecting involves two iterators, one over past events and one over live events, and each reports failure through its own `Err()` method:

```go
stream := client.Beta.Sessions.Events.StreamEvents(ctx, session.ID, anthropic.BetaSessionEventStreamParams{})
defer stream.Close()

history := client.Beta.Sessions.Events.ListAutoPaging(ctx, session.ID, anthropic.BetaSessionEventListParams{})
for history.Next() {
    // collect event IDs
}
if err := history.Err(); err != nil {
    panic(err)
}

for stream.Next() {
    // handle unseen events
}
if err := stream.Err(); err != nil {
    panic(err)
}
```

`history.Err()` belongs right after the history loop, before any live event is read, and `stream.Err()` follows the live loop. `defer stream.Close()` releases the stream when the function exits.